**Bash sandboxing in Claude Code, required through managed settings**

Bash sandboxing is a Claude Code feature in which the operating system restricts Claude's shell commands. It limits where those commands can write and which websites and servers they can reach. An administrator can make it mandatory on an organization's computers by delivering a sandboxing policy as managed settings. The rollout should begin with one test computer per platform.